**The connection dropped mid-upload and I never saw a response. My key only has `write:plugins`. How should I recover?**

Treat the upload as possibly stored. In the Plugins API, a missing response and any `5xx` leave the outcome open, so check what was stored before you resend. The exception is a `503` with `error_code: "registration_pending"`, which tells you that the files were stored.

A `404` almost never means that anything was saved. If the IDs that you sent are right and no other cause of a `404` fits, handle it like a `5xx` and check as well.

Your key is not enough for this yet. The checks, such as listing the plugin's versions, are reads, so the key needs a read scope in addition to `write:plugins`.